**Q: Does the computer-use-demo's `drive.py` strip my API key from the HTTP logs it saves? I believe it redacts auth headers.**

It does. `drive.py` is the Playwright script in the `verify` skill of the computer-use-demo in Anthropic's claude-quickstarts repository. It sets the model, picks a tool version, optionally sets the thinking mode, sends a prompt and waits for the loop to go idle. It then dumps the chat transcript and every HTTP exchange, meaning request headers and JSON plus response JSON. Before each exchange file is written, the values of the `authorization` and `x-api-key` headers become `[REDACTED]`:

```python
txt = re.sub(r"(?im)^(`?)(authorization|x-api-key): .*$", r"\1\2: [REDACTED]", txt)
```